**Worked Example: Following One Ticket Through Ramp's Claude Code Workflows**

This illustration strings together four workflows that Anthropic's customer story reports at Ramp, a financial operations platform. Each workflow is as Ramp described it, while their arrangement around a single ticket is only for teaching.

**The ticket.** Suppose a task is waiting in the project management system. Ramp's engineers connect such systems directly to Claude Code, an AI coding assistant, so nobody has to transfer the details by hand. Claude Code pulls the ticket context, works out the requirements and implements a solution. This is called ticket-to-code automation.

**The tests.** Suppose some tests then fail. Under Ramp's test automation setup, Claude Code examines the failures on its own, adjusts the code as needed and reruns the tests until all of them pass.

**The documentation.** A later developer will need to understand the code. At Ramp, Claude Code automatically produces comprehensive documentation across the codebase. The information is consistent and contextual, and it serves present development as well as future work.

**The incident.** Finally, suppose an incident occurs in the running system. Ramp was building incident management tools for this case, linking Claude Code to observability products such as Datadog and Sentry. Using Model Context Protocol (MCP) servers, Claude Code gathers logs, error reports and system metrics autonomously and gives engineers a consolidated view.

The first three workflows were described as in use, and the incident tooling was described as still being built.